`OfCompact20260112` is the variant of `anthropic.BetaContextManagementConfigEditUnionParam` that selects compaction in the Anthropic Go SDK. It takes a pointer to `anthropic.BetaCompact20260112EditParam`, and that struct can be left empty, with no fields set. Compaction is a beta Claude API feature, so the request also lists `compact-2026-01-12` in `Betas` and goes through `client.Beta.Messages.New`.

```go
Betas: []anthropic.AnthropicBeta{"compact-2026-01-12"},
ContextManagement: anthropic.BetaContextManagementConfigParam{
    Edits: []anthropic.BetaContextManagementConfigEditUnionParam{
        {OfCompact20260112: &anthropic.BetaCompact20260112EditParam{}},
    },
},
```